A museum's only developer, Tomás, is adding a visitor guide that answers questions about the exhibits through the Anthropic API. Visitors talk the way people do: "Who painted this?" and then "When did she die?" He assumes that the service on the other end will track who "she" is, and he plans no code for it.

What Tomás wants is a multi-turn conversation, an exchange in which Claude remembers context from earlier messages. With the Anthropic API, handling the conversation state is the developer's job, because Claude stores no history and treats each request as independent. His application should store each visitor's messages locally, label them with the "user" and "assistant" roles, and send the complete history with every request. Claude can then read the earlier answer about the painter when the second question arrives.